**Occasionally my custom tool answer gets a 400 during a Managed Agents workflow run and my whole listener crashes. Is my payload wrong?**

Not necessarily. The Claude Managed Agents (beta) server can refuse a `user.custom_tool_result` that arrives after it archived the thread, the agent's own event stream, in which the call was made. Log the refusal and keep reading. In Python, where `event` is the `agent.custom_tool_use` event and `result` is the tool's text output:

```python
try:
    client.beta.sessions.events.send(
        session.id,
        events=[{
            "type": "user.custom_tool_result",
            "custom_tool_use_id": event.id,
            "content": [{"type": "text", "text": result}],
        }],
    )
except anthropic.BadRequestError as error:
    print(f"Answer to {event.name} refused: {error.message}")
```

In TypeScript, start the `catch (error)` block with `if (!(error instanceof Anthropic.BadRequestError)) throw error;` so other failures still surface, then log `error.message`.